The AWS default credential provider chain lists sources of credentials for SigV4 (Signature Version 4) signing on Claude Platform on AWS; configure yours with a method that the SDK supports. The chain includes the environment variables `AWS_ACCESS_KEY_ID`, `AWS_SECRET_ACCESS_KEY` and `AWS_SESSION_TOKEN`, the shared credentials file `~/.aws/credentials`, and the shared config file `~/.aws/config` with SSO and `credential_process`. It also covers web identity (`AWS_WEB_IDENTITY_TOKEN_FILE` and `AWS_ROLE_ARN`) for IRSA and GitHub Actions, ECS container credentials, and the EC2 instance metadata service (IMDS). Check that the credentials work:

```bash
aws sts get-caller-identity
```